Fetching a single MCP tunnel from the shell, in an existing integration, takes a tunnel ID, a version header, a beta header and a bearer credential:

```bash
curl https://api.anthropic.com/v1/organizations/tunnels/$TUNNEL_ID \
    -H 'anthropic-version: 2026-10-21' \
    -H 'anthropic-beta: mcp-tunnels-2026-05-19' \
    -H "Authorization: Bearer $ANTHROPIC_API_KEY"
```

Here `$ANTHROPIC_API_KEY` fills the `Authorization` header. The command calls Get Tunnel on the Anthropic Admin API, which is deprecated, superseded by the Claude API's `/v1/tunnels`, and will be removed after a migration window.